A translation agency's backend listens for organization-level event callbacks from Claude Platform. One afternoon the company's encryption key was unusable for a while, and afterward the developer found a gap in the events her service had received.

This matches how organization webhooks (beta) behave with customer-managed encryption keys (CMEK). The webhooks stay available on the Claude API when CMEK is set up. However, while Anthropic can't use the Default Workspace's key, organization webhook endpoints that depend on that key lose their events. The dependency arises because endpoint names, descriptions, and signing secrets are encrypted with the customer's key when the Default Workspace uses one. She should treat the events from that period as lost, and keep the Default Workspace's key usable by Anthropic for as long as her backend relies on those endpoints.